Will earlier reasoning survive a model change in mid-conversation? Between Claude Opus 5 and Claude Fable 5.2, the answer depends on direction. Going from `claude-opus-5` to `claude-fable-5-2`, it survives. Going from `claude-fable-5-2` to `claude-opus-5`, it is lost for the turns after the switch. No failure signals that loss, since the request completes normally, and the removed content adds nothing to the bill. The cause is thinking block compatibility: the API drops Claude Fable 5.2 blocks before they reach Claude Opus 5, which can't read them.